**What still holds after an employee signs out**

The IT director of a logistics company has configured Claude Desktop through the Enterprise Admin Console. She asks her team which restrictions survive if a dispatcher signs out and stops using those settings.

Three kinds of control still apply in that case:

- **Device management:** deploy `forceLoginOrgUUID` in a machine-level managed profile, on Claude Desktop 2.37337.0 or later. The app then ignores an inference provider that a user sets up and limits standard Claude Desktop sign-in to the organization.
- **Network:** at the firewall or secure web gateway, block inference endpoints other than the company's provider's, and limit `api.anthropic.com` and `claude.ai` to the company's Claude organizations with tenant restrictions.
- **Inference provider:** use the provider's access policies to set who can send model requests.

These matter because the console alone doesn't keep a device on the organization's settings.